Anthropic advises Claude Enterprise organizations to limit the Identity & Access permission to trusted people. Anyone who manages Identity & Access is able to give a custom role an Owner's admin permissions, and their own role is one they can do this for. The setting that makes it possible is Owner access, announced in beta on October 20, 2026.